**`jwks_uri` and the allowed algorithm**

`jwks_uri` is the entry in the Sign in with Claude (beta) discovery document that points to Anthropic's public keys. A JWT library uses those keys to verify the signature on the ID token, a JSON Web Token whose claims are facts about the user, signed by Anthropic. The library needs a second input: the signing algorithm. Give it only the one that your app uses, which is ES256 unless the app was switched to RS256. Don't allow the full list of algorithms from the discovery document.